Keeping the input stream open for `can_use_tool` takes one extra step on Python Claude Agent SDK versions earlier than 0.2.140: register a `PreToolUse` hook that returns `{"continue_": True}`. The rest of a setup for Claude's clarifying questions streams the prompt from an async generator yielding `{"type": "user", "message": {"role": "user", "content": "..."}}`, supplies the callback through `ClaudeAgentOptions`, and prints the result of a successful `ResultMessage`. All of it runs through `query()`, with `prompt_stream` as the generator:

```python
async for message in query(
    prompt=prompt_stream(),
    options=ClaudeAgentOptions(can_use_tool=can_use_tool),
):
    if isinstance(message, ResultMessage) and message.subtype == "success":
        print(message.result)
```